For better performance than the PNG-stream conversion, a WPF app on the Zoom Video SDK can write pixels directly into memory. After `Lock()`, code in an `unsafe` block obtains the buffer and its stride:

```csharp
byte* backBuffer = (byte*)writeableBitmap.BackBuffer;
int stride = writeableBitmap.BackBufferStride;
```

With the pixels written, it calls `AddDirtyRect(new Int32Rect(0, 0, width, height))`, `Unlock()` and `Freeze()` in that order. The Zoom plugin's Windows UI Integration Guide, in Anthropic's knowledge-work-plugins GitHub repository, builds the object for this with `new WriteableBitmap(width, height, 96, 96, PixelFormats.Bgr24, null)`.